**Q: Publishing my HTML page as an artifact from Claude Code failed with an encoding complaint and "(+2 more)". What does that mean, and did anything get uploaded?**

Nothing was uploaded. Since v2.1.267, Claude Code checks the source file first and refuses the publish in two cases: the bytes don't decode as text, or the text already contains the replacement character `U+FFFD`. The first case begins like this in the Artifact tool result:

```text
file_path: the source file is not valid UTF-8 text (first invalid byte at line 12, column 40).
```

The line and column mark the first position to fix. A count such as `(+2 more)` after that position means further problem spots follow it in the file.